**Q: I created a Managed Agents session and figured that would start the agent on the job. Where does the actual task go?**

The task goes in as an event sent to the session after you create it. In Claude Managed Agents (beta), work is kicked off with a `user.message` event, whose `content` is a list of blocks. Using the Python SDK:

```python
BETAS = ["managed-agents-2026-04-01"]

client.beta.sessions.events.send(
    session.id,
    betas=BETAS,
    events=[
        {
            "type": "user.message",
            "content": [
                {
                    "type": "text",
                    "text": "Build a proposal for Meridian Health. Write to /mnt/session/outputs/proposal.md.",
                }
            ],
        }
    ],
)
```

`session` is the object returned by `client.beta.sessions.create`, and `events` is a list even for a single message. To follow progress afterwards, open `client.beta.sessions.events.stream(session.id, betas=BETAS)`.